**Q: I've been running Claude Managed Agents for a while and want a firm boundary on which sites the web tools can reach. Does the environment's network setting apply to them?**

Only one setting does. An environment is the sandbox configuration that agents run in, and among its `networking` choices, `limited` alone restricts `web_search` and `web_fetch`. Under `limited`, those two tools are confined to the hosts listed in the environment's `allowed_hosts`. If `allowed_hosts` lists no hosts, they return no page or search result, so list the sites the job must reach. The `unrestricted` choice places no such limit on the web tools, and it is meant for agents that must reach hosts you can't list in advance. Set `networking` explicitly instead of relying on the API default.